All the background renders in a podcast editing session had finished an hour earlier, so the developer assumed it was safe to ask the Claude Messages API to shrink the long chat. The request still failed with a 400 `invalid_request_error`:

```text
`compaction` cannot be used with a running or late `tool_result`
```

The request set the `compaction` parameter, which belongs to compaction on demand. The renders had been async tool calls, so `messages` still contained running results (`status: "running"`) and late results, the ones that follow an earlier result of the same call. What matters is whether those blocks are in `messages`, so the restriction applies even after every call has ended.

The fix is to leave `compaction` out of the request. How the developer can still shorten the conversation depends on whether `messages` already contain a `compaction` block that compaction on demand returned.